The `[1m]` variant of a model is what Claude Desktop's model picker offers as a 1M context option when the app is served from a Claude apps gateway. The option appears for each listed model that can run with a 1M context window, including Claude Opus 4.6 and later, Claude Sonnet 4.6 and later, and the Fable models. It requires Claude Code v2.1.284 or later on the gateway server. An entry gets no such option if an upstream maps it to a model without 1M support or if it names no Claude model.